`CLAUDE_CODE_AUTO_MODE_MODEL` is an environment variable that sets the model for the classifier requests Claude Code sends in auto mode. It takes a full model ID such as `claude-sonnet-4-6` and requires Claude Code v2.1.302 or later. The choice is not honored everywhere, since there are cases where Claude Code ignores the variable.

```bash
export CLAUDE_CODE_AUTO_MODE_MODEL=claude-sonnet-4-6
claude
```